**Q: I added context, format and constraints, and one problem in Claude's reply still won't go away. Now what?**

Treat the leftover fault as a sign that the prompt still leaves a question open. Find that question and answer it in the prompt. The same rule applies whenever a reply needs fixing before your Claude Platform app can use it. Work backward from the fault: imagine a colleague who has never seen your app, and ask what they would need to know to avoid that mistake. A stray "[phone number]" points to a fact you never supplied. Unwanted advice points to an unanswered question about what the reply should cover. Place the answer under context, output format, or constraints, then send the prompt again with several inputs.